The rate card, meaning the price sheet chosen for a Claude cost-reduction search, is useful before any eval is launched. Working out on paper what a candidate configuration would cost at those prices can exclude whole configurations with zero eval runs. The arithmetic belongs ahead of spending, and it uses the pricing basis locked for the search: the stated price sheet, cache-adjusted or flat accounting, and promo or standard pricing.